**Reference card: availability of dreams in Claude Managed Agents**

Dreams are jobs in which Claude reviews an agent's past sessions and produces a reorganized copy of its memory store, the store the agent writes to as it works. The table collects the terms under which the feature is offered.

| Item | Value |
| --- | --- |
| Release stage | Research preview |
| Platform | Claude API |
| Access | By request at https://claude.com/form/claude-managed-agents |
| Beta headers | `managed-agents-2026-04-01` and `dreaming-2026-04-21` |
| Zero data retention (ZDR) | Not eligible, except for self-hosted Managed Agents under Legacy ZDR |

**Retention.** A session in Managed Agents is a stateful resource. Its transcript remains until you delete it.

**Headers.** Two beta headers apply to dreams, one named for Managed Agents and one named for dreaming, and their dates differ.

**Models.** Whichever model you name when creating a dream is the one that runs the dreaming pipeline. Support is limited to these thirteen:

- Fable: `claude-fable-5-2`, `claude-fable-5-1`, `claude-fable-5`
- Opus: `claude-opus-5-6`, `claude-opus-5-5`, `claude-opus-5`, `claude-opus-4-8`, `claude-opus-4-7`
- Sonnet: `claude-sonnet-5-6`, `claude-sonnet-5-5`, `claude-sonnet-5`, `claude-sonnet-4-6`
- Haiku: `claude-haiku-5-5`

Among Haiku models, only `claude-haiku-5-5` is on the list. The supported versions numbered below 5 are `claude-opus-4-8`, `claude-opus-4-7` and `claude-sonnet-4-6`.